The claude-desktop-buddy device, Anthropic's desk pet for Claude, has a Power button on its left side. A short press toggles the screen off, and holding it for about 6 seconds does a hard power off. The device also reacts to motion: a shake makes the pet dizzy, and lying face-down makes it nap so that its energy refills. After 30 seconds of no interaction the screen powers off automatically, but it is kept on while an approval prompt is up. Any button press wakes it.